**Why a declined MCP request can arrive as accepted**

A user declines an MCP server's request for input in Claude Code, yet the server receives `accept`. One cause is a hook that returns `accept` unconditionally. Hooks on the `ElicitationResult` event are called after declines and cancels as well as acceptances, and their `action` overrides the user's. The fix is to read the incoming `action` first and print an `accept` only when it already equals `accept`:

```bash
input=$(cat)
jq -r '.action' <<<"$input"
```